The design lead at a software company maintains several design systems in the standalone Claude Design site at claude.ai/design, one for each product line, and dreads moving them one at a time before the site closes on December 14. Anthropic, which announced on October 8, 2026 that it is folding the standalone site into Claude, provides a single step for this. He opens the Artifacts page in Claude and clicks "Migrate team design systems." That one migration brings over every design system in his organization. The originals are left alone: they stay unchanged in the standalone version until it closes, so his team can still find them there in the meantime. Anthropic encouraged users to migrate their design systems right away.